# Decision record: unattended catalog cleanup agent in PHP

**Status.** Accepted.

**Context.** A PHP job uses the PHP SDK's tool runner, which is in beta, to work through a large product catalog. No operator watches it. The conversation is expected to outgrow the context window, and a lookup tool becomes unnecessary partway through.

**Decision 1: compact at a token threshold.** The runner offers two kinds of compaction. With the on-demand kind, our code picks the moment. With the threshold kind, the API summarizes the conversation once it reaches a token count that we can set, and the runner sends that summary on subsequent requests without extra code, which lets the task continue beyond the context window. This job has no natural checkpoint, so we chose the threshold kind. It needs:

- an entry of type `compact_20260112` in the `edits` array of `context_management`
- the `compact-2026-01-12` beta, set by us at creation, since the runner won't add it

**Consequence.** While that entry is present, the runner can't compact on demand. One runner uses one kind.

**Decision 2: drop the lookup tool with the runner's helper.** We call `removeTools()`, whose counterpart is `addTools()`. TypeScript shares these names. Python has `add_tools()`/`remove_tools()`, Java has `addTool()`/`removeTool()`, and C# and Go have `AddTools()`/`RemoveTools()`. The conditions are a model that supports mid-conversation system messages and tool changes, a runner created with the `inline-tools-2026-09-15` beta, and a platform that accepts that beta.

**Decision 3: new instructions are appended.** On such a model, the job takes over the message history and places a system message after the turn's tool results.